The Agent tool is how Claude invokes subagents in the Claude Agent SDK, so a `tool_use` block with `name` equal to `"Agent"` in the streamed messages marks a subagent invocation. The block's input field `subagent_type` identifies which subagent was called. This TypeScript check also accepts `"Task"`, the name used before Claude Code v2.1.63:

```typescript
const msg = message as any;
for (const block of msg.message?.content ?? []) {
  if (block.type === "tool_use" && (block.name === "Task" || block.name === "Agent")) {
    console.log(`Subagent invoked: ${block.input.subagent_type}`);
  }
}
```